"Allow" is the permission step for custom widgets in Claude for iOS, which Claude makes in a chat (beta on Pro, Max, and Ultra). A widget that uses a connected app (a connector), location, Claude, or an outside website waits until the user taps "Allow" in the Claude app. From then on it can use them even while the app is closed. Each widget can use one connected app, and a scheduled task can combine content from more. The user is responsible for following the terms of the services the widget uses, including any limits on automated access.